**Level 3 reranking in the Claude Cookbook RAG guide**

Level 3 of the Claude Cookbook guide "Retrieval augmented generation" (published July 2, 2024) is titled "Re-Ranking with Claude". Retrieval augmented generation, or RAG, means fetching documents from a knowledge base and giving them to Claude as context for a question. At this level, the documents that vector search returns are not passed along directly: Claude first reassesses them and puts them in a new order. The step draws on Claude's understanding of the context and nuances of both the query and the documents, and its goal is more relevant context.